**Q: What's actually inside the Oak National Academy plugin for Claude?**

Seven components, according to its Claude marketplace listing:

- `audit-sequence` and `sequencing-auditor` check a draft plan or curriculum sequence against Oak's thread-graph of coherently sequenced units.
- `find-misconceptions` and `misconception-miner` surface pupil misconceptions for a topic, each with a concrete teacher response.
- `oak-accessibility` makes any artefact meet the WCAG 2.2 AA accessibility standard and audits existing artefacts against it.
- `oak-curriculum-principles` applies Oak National Academy's six curriculum principles.
- `oak-curriculum-principles-mcp-enabled` grounds those six principles in Oak's live curriculum data using the Oak Curriculum MCP server.